Aisha manages the office of a small architecture firm. The partners have asked her to create the firm's Claude Console organization and to get the company's tax number on file from the very first day, so that nobody has to return to it afterward.

Claude Console lets her do this as part of sign-up, depending on the firm's location. The steps are:

1. Enter the firm's address information during the sign-up process.
2. Look for the optional tax or VAT ID field, which appears if the address is eligible for tax purposes.
3. Type the firm's tax or VAT ID into that field.
4. Continue with sign-up, which can proceed if the ID is entered correctly.

The address comes first in this order, so Aisha will not see the ID field before she has filled it in.